`claude plugin validate` reports an error when the `skills`, `agents`, or `commands` directory that you name as the path is itself a symlink. The same happens when that directory's parent `.claude` directory is a symlink. In either case Claude Code checks nothing in the directory. The fix is to name the real directory in place of the link.

```bash
claude plugin validate <path>
```